A private equity associate is screening clinic operators and notices that revenue alone says little about how they differ. Her manager suggests mapping them on a 2x2 matrix, a grid formed by two axes, and leaves the choice of axes to her.

Healthcare is one of the five industries covered in the Frameworks Reference, which belongs to the competitive-analysis skill of the Market Researcher plugin in Anthropic's GitHub repository anthropics/financial-services. Two common axis pairs are listed for it. Care setting × payer mix is the first, and technology enablement × service breadth is the second.

She can build either chart. On the first, each operator is positioned by where it delivers care and by the mix of parties that pay for that care. On the second, the position depends on how far technology supports the business and how wide its range of services is.